**When a skill's command has grown too complex**

Difficulty getting a command right on the first try is the signal for an Agent Skill author to change approach. A short invocation, a tool name plus a few flags, can stay inline in the `SKILL.md` instructions. A command that has outgrown that size is more reliable after the author moves it into a script, tests it, and bundles it in the skill's `scripts/` directory. The instructions then tell the agent to run that script.

```bash
bash scripts/validate.sh "$INPUT_FILE"
```